**Thinking blocks with empty text can't leak anything, right? I'd rather keep those when I purge a secret.**

They have to go as well. In a Claude thinking block with empty text, the `signature` holds the reasoning in encrypted form. Any `thinking` or `redacted_thinking` block can repeat a secret, personal data, or injected text, and you can neither read nor edit what's inside. On models with preserved thinking, such as Claude Sonnet 5.6, delete every such block after the first place the text appeared. If the text was in `system` or `tools`, that means all of them.

Sending `"drop_block"`, which is an option after you trim history yourself, isn't enough here, since the blocks would stay in your stored history. Once they're deleted, the conversation carries on without that reasoning.